One way to connect a Model Context Protocol (MCP) tool to a user interface is to declare the UI resource up front and then hand back a link to it in the tool's result. The designers of the MCP Apps extension looked at this arrangement and put it off, with gaps in performance optimization as the stated reason. Their proposal, SEP-1865 (created 2025-11-21, now Final and not revised for later changes), names the deferred option resource links and associates tools with `ui://` resources via metadata.